**How to run a prompt-cache health check on a Claude API app**

Run this check as Step 0 of an eval-driven cost-reduction search, the procedure that lowers a Claude app's cost while an eval confirms that quality holds. It comes before any other lever because the order of the search is fixed: a step that is postponed spoils or wastes the work done in the meantime.

Treat caching here as configuration. You aren't searching over cache settings for a cheaper option. You are confirming that the cache works, because every cost figure that you collect afterward is only as accurate as the cache is healthy. The dominant way it fails is silent invalidation, so look for evidence directly.

1. **Confirm that cache breakpoints are set.** Inspect the requests that the app sends.
2. **Read the cached prefix for dynamic content.** The prefix, the part of the prompt that is cached, should contain none.
3. **Look at `cache_read_input_tokens` in responses.** The value should be nonzero.

All three conditions need to hold for the check to pass.

Keep the check handy, because you will repeat it. Run it again after each model decision and each effort decision, including every step of the model × effort walk, where you move between combinations of model and effort setting. A pass at setup doesn't establish that the cache survived the next change.

Three habits support the check over the life of the search. Verify the cache again whenever something changes. Learn how a healthy cache loop appears in the usage fields of responses. When cache reads fall, track down the specific invalidator that caused the drop.